The `design-handoff` skill, part of the design plugin in Anthropic's GitHub repository anthropics/knowledge-work-plugins, sorts the contents of a developer handoff into five areas under the heading "What to Include". They are visual specifications, interaction specifications, content specifications, edge cases and accessibility. Each area has its own list of items, such as exact measurements under visual specifications and focus order under accessibility.